An administrator at a logistics firm is reviewing a plan for a parcel-tracking assistant built on Claude with Amazon Bedrock. He asks the developer which system actually contacts the carrier for a parcel's location: Claude or the firm's own server.

With tool use, the feature that bridges Claude and external data sources, it is the firm's server. Claude analyzes the customer's question and asks for the tracking data it needs. In the next step, called data retrieval, the developer's server runs code to fetch the requested information and then sends that data back to Claude. The code that does the fetching is the tool function, which the developer writes, and the returned data corresponds to the ToolResult part. Claude then uses the data to give the customer a complete, informed answer.